Launch week is approaching for a travel-itinerary planner, and its lead engineer plans to have each travel agency's own Claude organization billed for the itineraries it generates. The team's release checklist asks how stable each outside dependency is.

The feature in question is linked billing in Claude Platform OAuth, and the honest entry on the checklist is "beta." Claude Platform OAuth, including linking customers and managing them afterward, is a Beta Service. That means prerelease software, provided under the developer's agreement with Anthropic (for example, the Commercial Terms of Service) together with the Service Specific Terms. Endpoints, parameters and behavior can change while the beta lasts, and the service might not be suitable for production use. The engineer should weigh that before making agency linking a launch requirement, and should expect that integration code may need updates.